**Q: I'm new to privacy contracts. Our customer's DPA says they can give us binding "instructions." That sounds harmless, but does the dpa-review skill see a problem?**

It does see one. In a Data Processing Agreement (DPA), the processor handles data on behalf of the customer. The dpa-review skill in the privacy-legal plugin of Anthropic's claude-for-legal repository treats a customer's right to issue binding "instructions" as open-ended operational control over the processor. The remedy it gives Claude is to define the term, so that instructions are those "documented in the Agreement or agreed in writing". This clause appears in the skill's defensive review, which applies when your company is the processor and the customer has sent its own DPA.